In the Claude Tag API (beta, Claude Enterprise organizations only), `error.details.slack_channel_id` is the field of a channel setup error that holds the ID of the Slack channel that was just set up. An ID can come back with an error because a setup request (Set Up Slack Channel) runs in two steps. The API first sets the channel up and then applies the settings from the request. A channel setup error reports that step one succeeded and step two did not.